A product manager who writes small scripts in Claude Code has reached the point where she needs an ID and a secret to link her task boards, and she does not know where those credentials come from.

For the Asana plugin for Claude Code, they come from an Asana OAuth app that she creates herself, since Asana's V2 MCP server requires each user to bring one. She opens the Asana developer console at `https://app.asana.com/0/my-apps` and creates a new app. Under **OAuth**, she adds this exact Redirect URL:

```
http://localhost:8080/callback
```

Then she copies the Client ID and the Client Secret. Both are used in the next step, when the Asana V2 server is added to Claude Code with `claude mcp add`. The redirect URL has to be entered exactly, and its port must match the `--callback-port` value given in that command.